An enablement lead rolled out a Claude plugin to the recruiting team last month. The dashboard shows an org-wide total, but she can't tell which recruiters have actually used it and which only have it installed.

The Claude Enterprise Analytics API breaks this down by person. Its skills, plugins and connectors endpoints each accept this parameter:

```
group_by[]=user_id
```

It turns org-wide totals into one row per user per skill, plugin or connector. She calls the plugins endpoint with it, filters to her plugin by name, and sees which team members have invoked it. The skills endpoint shows the same way who runs a given skill and how often.

These endpoints can also group by RBAC group (role-based access control group) or by product surface. They update daily with roughly a one-day lag.